The Meeting SDK macOS Guide, included in the partner-built Zoom plugin for Claude in Anthropic's knowledge-work-plugins repository, closes its practical guidance with advice about upgrades. Its third item says: "Validate immersive/share/annotation feature paths after each SDK upgrade." The SDK in question is the Zoom Meeting SDK for macOS, and the check is meant to be repeated every time that SDK is upgraded.